The handle-bad-review skill, included in the Review Replies for Etsy plugin in the Claude marketplace, answers a negative or unfair Etsy review calmly. It produces two pieces of text: a public reply and a private message to the buyer. According to the plugin's listing, it is intended for a seller who got a 1, 2 or 3 star review or who is upset about a review.